# Following one request through an EFS workspace

Suppose an application sends a Messages API request to Claude Fable 5.2 from a workspace configured for Enterprise Frontier Safeguards (EFS). EFS is in beta. It gives eligible organizations Zero Data Retention (ZDR) on Claude's most capable models, and it suits those that need their Sealed Safety Data to stay in their own cloud account.

**The request is in scope.** EFS covers Messages API requests in that workspace no matter which model they name, so a call to a different Claude model would be covered too.

**Anthropic keeps nothing of the exchange.** Neither the prompt nor the response is retained by Anthropic.

**A sealed record goes to the customer's bucket.** That record is Sealed Safety Data: the prompts, the responses and the model reasoning, encrypted in Anthropic's format. Owning the bucket does not let the customer's team read it. Encryption uses either the customer's own key, which is recommended, or an Anthropic-managed key.

**Monitoring still happens.** Anthropic runs automated safety monitoring under EFS. What it flags is called a Safety Case.

**A person at the customer looks at any flag.** Anthropic Human Review is always off under EFS, so Safety Cases go to people in the customer's organization. The bucket and this in-house review are both part of EFS, and one does not come without the other.

**Some side data follows a different path.** If the request uses a Claude Platform feature that stores data for its own use, EFS does not cover that data, even though it arose inside a Messages API request. Code execution containers, Files API uploads, Batch API results and Claude Managed Agents sessions are examples.